The Novasol plugin for Claude gives access to thousands of bookable holiday properties, according to its listing in the Claude marketplace. The listing puts its coverage at 18 European countries and says the whole search takes place within a conversation with Claude.